A department head wants concrete examples to show her marketing, sales and engineering leads before they try Claude's Research feature together with the Google Workspace integration. Anthropic's April 15, 2025 announcement suggests one use for each. Marketing teams can plan launches by having Claude gather competitive intelligence from the web while pulling product specs, positioning and strategy documents into launch plans. Sales teams can prepare client briefing documents from correspondence history, calendar invitations with meeting notes, and the latest updates about the prospect's company. Engineers can have Claude analyze design documents and system specifications alongside external API documentation, implementation patterns and security best practices, to create solutions that integrate with existing systems. The marketing and engineering examples draw on both internal and external material.